Consider a research agent that runs a search, weighs the results, and only then picks its next tool call. For Claude to produce thinking at that midpoint on the Claude API, after the tool results have come in, the request needs interleaved thinking. Adaptive thinking brings it along with no extra step. Under manual extended thinking, a developer has to check the specific model, as support is model dependent. Without it, Claude answers tool results with text only.